**A skill's `model` setting and subagent fallback in Claude Code**

The `model` setting on a skill got a narrower reach in Claude Code 2.1.330 (November 20, 2026). When Claude runs a skill that has it, subagents, forks, compaction and `/recap` stay on the session's model. Skills marked `context: fork` are the exception to this change. The same release made a subagent's model fallback carry over: agents with no model, and forks, that the subagent then starts run on the fallback, and the agents they start use its Bedrock region.